**Claude Code on a PC managed with Windows Package Manager**

Everything on Benedikt's Windows PC comes through one package manager, from his editor to his browser. A hobbyist who builds home weather dashboards, he wants Claude Code to fit the same routine, and he does not want to guess at the right way to update it.

Claude Code 2.1.2, dated January 9, 2026, added support for installations made with Windows Package Manager, known as winget. The support had two parts: automatic detection, so that Claude Code recognized a winget installation without being told, and update instructions for such an installation.

Benedikt can keep Claude Code as a winget installation and follow the update instructions that it provides. To confirm that his copy is 2.1.2 or later, where this support began, he runs:

```bash
claude --version
```